Every span and log record from Claude for M365 carries the resource attribute `service.name`, with the value `office-agent`. A deployment can replace it: a custom pair that reuses a key the add-in already sets overrides the add-in's value. Such pairs are written as `key=value` and joined with commas into one string, a value cannot hold a comma, and the add-in skips any pair that lacks a key or a value. The string is the value of `otlp_resource_attributes`, a key that the add-in does not honor under Claude account sign-in.